`claude-haiku-4-5-20251001` is the ID for Claude Haiku 4.5 on Claude Models on Google Cloud (Anthropic managed), and it needs an edit during migration to Claude Models on Google Cloud (Google managed). The Google managed form is `claude-haiku-4-5@20251001`. The same rule covers every model earlier than Claude 4.6: replace the hyphen that precedes the snapshot date with `@`.